`.Aggregate()` and `.CollectAsync(aggregator)` are alternatives in the Claude API C# SDK, and a stream should be consumed with only one of them. The reason is that each pass over a stream from `client.Messages.CreateStreaming(parameters)` sends a new request. `.Aggregate()` fits when the final `Message` alone is wanted. `.CollectAsync(aggregator)`, used with a `MessageContentAggregator`, fits when events must be handled as well.

```csharp
// final Message only
Message onlyResult = await client.Messages.CreateStreaming(parameters).Aggregate();
```